**Q: Why would the Claude SDK's refusal fallback middleware give me a 400 on the retry? The original call is in fast mode, and I never mentioned speed in the fallback entries.**

A: Leaving it out is the likely cause. In client-side fallback, an entry without `speed` retries a fast mode request at `"fast"`, and a model with no fast mode answers that with a 400 error.

The middleware has a second chance for other errors: if that retry gets a 429 or 529 error instead, it sends the request once more without `speed`. An entry that sets `"fast"` explicitly doesn't get this treatment and stays fast only.

To retry at standard speed and avoid the 400, set `speed` to `null` (not `"standard"`) on each entry, for example `{"model": model, "speed": None}` in Python.